**Q: Our team is small, and we were thinking we'd just read every response ourselves and rate it. Honestly that feels like the most trustworthy route. Any reason not to?**

What you describe is human grading: people manually review and score the model's outputs. In Claude Academy's course on Claude with Google Cloud's Vertex AI, human graders rank as the most flexible of the three grader types used in prompt evaluation, because a person can evaluate a response against any criteria imaginable. The downsides are significant, though. Reviewing by hand is time-consuming and tedious. The two alternatives are code graders, which check outputs programmatically with custom code, and model graders, which use another AI model to assess quality.